**What are `stats-cache.json` and `cache/changelog.md` in `~/.claude`?**

*Found both while poking around. Do they age out on their own?*

They don't. Claude Code's retention sweep, the automatic cleanup of files older than `cleanupPeriodDays`, doesn't remove either one, and both stay until you delete them yourself.

`~/.claude/stats-cache.json` holds the aggregated token and cost counts that the `/usage` command shows. `~/.claude/cache/changelog.md` is a cached copy of the Claude Code changelog, which is what `/release-notes` displays, and Claude Code refreshes it in the background. So if `/usage` totals are what you're tracing, look at the first file; if it's release notes, the second.